Phrases about putting a Zoom meeting in a web page, such as "embed meeting web", "web meeting sdk" or "javascript meeting", are listed as triggers for one skill in the partner-built Zoom plugin for Claude. So are the framework phrases "meeting in react", "meeting in nextjs", "meeting in vue" and "meeting in angular", along with "component view", "client view" and "sharedarraybuffer". The skill carrying this list is `zoom-meeting-sdk-web` in anthropics/knowledge-work-plugins, and its frontmatter marks it `user-invocable: false`.